**Approval prompts slow down my pipeline. Can I switch the record-changing agent to `always_allow`?**

On Claude Managed Agents (beta) I have a lead agent, a fetcher for research, and a writer that runs commands. Only the lead talks to the writer.

**Answer:** Leave the writer's permission policies on `auto` or `always_ask`. Text from outside can still reach it in two hops. The fetcher assembles its results from untrusted pages, the lead reads those results, and the lead can forward their text in the task it gives the writer. The writer is the agent that holds the tools for writing files, running commands, and changing records, so injected instructions would matter most there. It should also have no web tools. It reads only the lead's task and returns its result.